An onboarding flow that Priya built with AI help has shipped, and users are abandoning it halfway. In the team retrospective, everyone blames the last thing that the assistant produced, and someone suggests simply generating it again.

Claude Academy's "AI Fluency for builders" course points her further back. One of its key takeaways is that most AI failures trace back to description, discernment or diligence failures made earlier. Those are three of the four competencies in the course's 4D Framework, whose full set is Delegation, Description, Discernment and Diligence. The claim covers most failures, not all of them. For Priya, it means reviewing the earlier steps of the collaboration under those three headings instead of looking only at the final output. The takeaway appears in the first lesson, and the next lesson introduces the 4D Framework.